The Xpert Hemorrhagic Fever test is a Cepheid test that detects the Ebola Bundibugyo strain, according to the company's testimonial on Anthropic's Claude for Life Science Teams page. Cepheid, a Danaher company, said there that it was relying on this test for the Ebola outbreak under way at the time. The same testimonial describes Cepheid's use of Claude on regulatory documentation for diagnostics in development.